To record the unique ID of a Claude API call that succeeded, read it from the response; the route depends on the SDK language. Ruby needs middleware. The C#, Go, Java, and PHP SDKs surface it through their raw-response accessors. Rust has `request_id()` on the top-level response object, while TypeScript and Python name it `_request_id`, with a leading underscore, as in this Python code:

```python
client = anthropic.Anthropic()

reply = client.messages.create(
    model="claude-sonnet-5",
    max_tokens=1024,
    messages=[{"role": "user", "content": "Name three rivers."}],
)
print(reply._request_id)
```